Marking a block with `cache_control` in a Claude Messages API request makes it a breakpoint, the only kind of position where prompt caching writes. Each marked block yields exactly one cache entry, which is a hash of the prefix that ends at that block. Earlier positions get nothing of their own. With a lone breakpoint on block 8, for instance, one entry is written at block 8 and none at blocks 1 through 7.